**Someone pasted our MCP tunnel connect token into a shared channel. Is that really a big deal? I have no proof that anyone copied it.**

Yes, treat it as a leak. With MCP tunnels in Claude Enterprise, anyone who copies a connect token could take requests that were meant for your MCP servers.

Proof of misuse isn't the trigger. Run the leak response in either of these situations:

* You find a connect token or a setup token somewhere others can read it.
* You suspect that someone copied one.

A token sitting in a shared channel meets the first condition, so an Owner should open the tunnel's page and begin cutting off that access immediately.